**Noticing when the Claude Desktop configuration has changed**

A monitoring job that watches the Claude Desktop configuration through the Admin API needs to catch every edit, including a switch of `status` between `active` and `disabled`. Comparing `checksum` values misses that switch, because the digest covers only `config` and `group_settings` in the form they are returned. The reliable signal in the `desktop_config` document is the integer that rises on each change, `version`.